**Fix order for `needs an entry for the wait tool`**

`a request with a running or late result needs an entry for the wait tool` is a 400 error from the Claude Messages API, resolved in this order:

1. If `tools` has a custom tool named `wait`, rename it and its earlier calls in `messages`. That tool doesn't count as the wait tool.
2. Declare the wait tool in `tools`.
3. On a message thread, replay the conversation in a new create request that declares the wait tool, since a continue request can't send `tools`.